**I'm going through marketplace plugins and noting what each one exposes to Claude. How many tools does The Economist - Graphs come with, and what are they called?**

The Economist - Graphs lists exactly one tool on its page in the Claude marketplace:

```
economist_trump_approval_tracker
```

The name matches the plugin's stated purpose. According to the listing, the plugin retrieves and visualises data from The Economist's Trump tracker, covering the president's popularity at national and state level and on issues including the economy, health care and immigration. The listing also says that the tool returns the latest figures and analyses trends where time-series data are available. No second tool appears under the listing's Tools heading.